# Test Plan: A Streaming Tool Agent with Server-Side Fallback

This plan covers an agent that streams from the Claude API, calls tools, and enables server-side fallback (beta, header `server-side-fallback-2026-07-01`), which retries a refusal on another model.

| # | Scenario | Expected handling |
| --- | --- | --- |
| 1 | Refusal before any output | Tolerate a delayed first event. `message_start` names the fallback model, and the `fallback` block precedes the answer. |
| 2 | `fallback` block parsing | Accept `content_block_start` followed by `content_block_stop` with no deltas. The retry shares the stream, and received content is never withdrawn. |
| 3 | Fallback model calls a tool | Process it normally, since fallback models can call tools as the requested model can. |
| 4 | Refusal while a client, server or MCP tool-use block is open | Expect the refusal with no retry. The block's input can be cut off, and a token for the agent's own retry can still be present. |

Scenario 4 differs without streaming: a non-streaming request that has no schema is retried at that point.

The remaining cases involve structured outputs or strict tool use, and they apply when the requested model or a fallback model is later than Claude 5.5. Each can end in a refusal with no further attempt.

- **Stream only:** the refusal cuts off a strict tool call.
- **Stream only:** text has already been delivered and the request has a JSON output format.
- **Either mode:** the refusal follows a tool call that didn't match the schema. No fallback credit token comes with it.
- **Either mode:** the refusal follows JSON output that didn't match the schema. Redeeming the token can return a 400 error. Verify that the agent then resends without the token when no server tool ran, and passes the error to its caller when one did, because a retry would run and bill that tool again.